`skills/oauth/references/granular-scopes.md` is a reference file in the Zoom plugin, which lives at `partner-built/zoom-plugin` in Anthropic's knowledge-work-plugins GitHub repository. It consists of tables that pair each Zoom API endpoint with the granular OAuth scope listed for it. Across the Zoom Contact Center groups Agent Statuses, Asset Library, Call Control, Campaigns, Dispositions, Engagements and Flows, every scope follows one shape, in which the action is read, write, update or delete:

```
contact_center:<action>:<resource>:admin
```

One example is `contact_center:read:flow:admin`, the scope for getting a flow.